`ToolSearch` and `WaitForMcpServers` are the two tools through which Claude, in Claude Code, waits for an MCP (Model Context Protocol) server that is still connecting in the background. The wait happens when your request needs tools from that server. With tool search, which is the default, the wait takes place inside the `ToolSearch` call. In a configuration without tool search, Claude uses the `WaitForMcpServers` tool instead.